**Local files can leave your machine through a request body**

Any file your account can read could end up in a Claude API request if the JSON or YAML fed to the `ant` CLI on stdin points at it. For that reason, a stdin body deserves the same trust as a command you type yourself, and a body you can't vouch for shouldn't be used. The mechanism is the `@` file reference: a quoted path starting with `@`, which the CLI swaps for the file's contents. Writing `system: "@./prompts/researcher.txt"` in stdin YAML triggers it, and so does `data: "@./scan.pdf"` in a structured flag value like the one given to `--message`.